**Keeping a Monday digest consistent from week to week**

A digest that reads the same way each Monday comes from naming its contents in the Slack message that schedules it. "Deals that moved stage last week" covers what moved, "deals stalled more than two weeks" covers what is stuck, and "renewals due in the next 30 days" covers what is coming due. Placed after `@Claude every Monday at 9am, post a pipeline digest:`, these three items form Claude Tag's weekly pipeline digest prompt.